# Handover notes for a new EFS storage administrator

You are taking over the customer-owned buckets that your organization uses with Enterprise Frontier Safeguards (EFS).

**Terms.** EFS is in beta. Your organization's access falls under its agreement with Anthropic. Examples of such agreements are the Commercial Terms of Service, the Service Specific Terms, and the Internal use only terms.

**Labels you will see.** The Claude Console gives every bucket, whether Amazon S3 or Google Cloud Storage, one status. Four of them relate to testing and current use:

- A bucket that hasn't passed **Test setup** reads **Needs setup**.
- After passing **Test setup**, a bucket with no workspace using it reads **Ready**.
- **Active** tells you that a workspace is set to use the bucket.
- **Failed last check** reports that the most recent check didn't pass.

Two more cover the end of a bucket's use. **Draining** marks a bucket that a workspace used before and none uses now, and you must keep both the bucket and Anthropic's access to it. **Deleting** appears while Anthropic completes a delete of the storage destination, and you can't use the destination then.

**Getting a full list by script.** For Amazon S3 buckets, the Admin API offers `GET /v1/organizations/external_storage`. The most recent buckets come first. A page holds 20 entries unless you pass `?limit=`, which goes as high as 1,000. To continue, take `next_page` from the response and send it as `?page=`.

**One limit on the labels.** If Anthropic's daily check is inconclusive, the status and last-checked time stay where they were, even for a bucket that has stopped working.